# The Structure of the Entity Compliance Tracker

The entity-compliance skill, part of the corporate-legal plugin in Anthropic's claude-for-legal repository, stores a company's filing obligations in one YAML file: `~/.claude/plugins/config/claude-for-legal/corporate-legal/entities/compliance-tracker.yaml`. A comment in the file's header warns that deadlines are reference only and must be confirmed with the registered agent or Secretary of State.

Three blocks sit at the top level. `metadata` holds the company name and the generated, last-updated and last-audit dates. `custom_jurisdictions` collects manually added US states or countries that the built-in reference table lacks, and it stays empty until a new jurisdiction is encountered. `entities` carries the rest, nested three levels deep: an entity contains jurisdictions, and each jurisdiction contains filings.

```yaml
entities:
  - name: "[Entity Name]"
    type: "[Corporation / LLC / LP / other]"
    state_of_formation: "[state]"
    formation_date: "[date or null]"
    status: "[active / dormant / dissolving]"
    registered_agent: "[CT Corp / National / in-house / other]"
    notes: ""

    jurisdictions:
      - state: "[state]"
        qualification: "[domestic / foreign]"
        qualified_date: "[date or null]"
        agent_managed: false
        local_agent: "[name or null]"
        filings:
          - type: "[Annual Report / Franchise Tax / Statement of Information / Biennial Statement / other]"
            due_date: "[YYYY-MM-DD]"
            due_basis: "[fixed date / anniversary month / other]"
            last_filed: "[date or null]"
            last_fee: "[amount or null]"
            status: "[current / due_soon / overdue / unknown]"
            confirmed_good_standing: "[date or null]"
            notes: ""
```

Two field names recur with different meanings. An entity's `type` is its legal form, while a filing's `type` names the document or tax owed. An entity's `status` is active, dormant or dissolving, while a filing's `status` tracks its deadline. At the middle level, `qualification` records whether the registration is domestic or foreign, and `agent_managed` starts as false and is set true for international entities whose compliance a local agent handles.